`updated_at` in a Claude API `UserProfile` object is the RFC 3339 timestamp of the profile's last modification, for example `"2026-03-15T10:00:00Z"`. It normally also changes shortly after Anthropic gives the profile an approval or withdraws one. Other changes to the statuses that Anthropic reports do not always move it. Code that depends on a status should therefore read the status itself and not watch `updated_at` for a change.